**Three ways a subagent call can come back**

A subagent call in the TypeScript Agent SDK can return with the work finished, with the work launched in the background, or with the work sent by Claude Code to a cloud session. Each outcome has its own set of fields, so code checks one discriminator before reading anything specific. Finished work reports `status: "completed"`, background work reports `status: "async_launched"`, and cloud work reports `status: "remote_launched"`. The union holding all three shapes is `AgentOutput`, the output type of the `Agent` tool.

```typescript
if (out.status === "remote_launched") {
  console.log(out.sessionUrl); // out: AgentOutput
}
```